**We're planning a launch. How many days does review take for a plugin or connector in Anthropic's directory?**

There is no set number of days, because review time for a directory submission isn't fixed. That holds for both submission kinds, plugin bundles and MCP connectors, so a launch date can't be calculated from a guaranteed turnaround. What you can do is watch the submission's progress. The developer portal at claude.ai/directory/manage, where you submitted it, shows its current state. If a status is unclear, the "Track your directory submission" guide explains what each status in the portal means and who acts next.